An analyst at an online shoe shop keeps getting asked which of two creator videos "caused" more sales. Nobody agreed beforehand on what counts as a sale or how long after seeing an ad a purchase should be credited to it.

The `ugc-attribution-testing` skill addresses this gap. It is part of UGC Video Ads Skills - Automations.app, an instruction-only plugin in the Claude marketplace for user-generated content (UGC) video ads. Its listing says the skill builds a measurement plan for UGC video ad experiments with four elements:

- clear metrics
- attribution windows, the period in which a result is credited to an ad
- conversion definitions, which settle what counts as a result
- honest causal limits, meaning what the experiment cannot prove

The last element speaks to her colleagues' question, because the plan states how far a claim of cause can go.